A frontend developer at an engineering consultancy built a dashboard that lists files Claude created, with a date, a file type and a size in each row. It crashes on certain files because one of those values is missing.

The missing values are permitted by the Claude Compliance API. In `GeneratedFileRetrieveResponse`, the metadata object for a Claude-generated file, three descriptive fields are provided only when available:

```
created_at: string or null
mime_type: string or null
size_bytes: number or null
```

`created_at` is the file creation timestamp in date-time format. `mime_type` is the MIME type of the stored file, and `size_bytes` is the stored file's size in bytes, given as a number. Her fix is to test each field for null before formatting it and to show a placeholder such as a dash when the value is absent.